# Decision Guide for Professors Setting Up Claude for Law School Clinics

A supervising professor adopting Claude for Law School Clinics, a plugin in Anthropic's anthropics/claude-for-legal repository, faces several decisions.

**Is the plugin appropriate for every case type?** Not necessarily. Its README flags immigration, criminal defense, domestic violence, and some family and civil rights matters as involving heightened confidentiality that requires additional safeguards. If the clinic handles these, decide whether to use the plugin for them at all.

**Will clients be told about AI use?** The clinic decides whether and how to disclose it, and documents the choice. The README points to ABA Formal Opinion 512 (2024), state bar AI guidance where it exists, and Model Rules 1.1, 1.4, 1.6 and 5.3 for consent and disclosure practices.

**Are you configuring the whole clinic or one practice area?** For the clinic, run `/cold-start-interview` once; it covers practice areas, jurisdiction, supervision style and handbook/rules upload. For one practice area, use `/build-guide` to author intake questions, review gates, cross-plugin checks and a pedagogy posture of assist, guide or teach. The second command tunes skills and is no substitute for the first.

**Do you want formal review?** It is one of three supervision models. With it enabled, `/supervisor-review-queue` lists the work that is waiting so you can approve, edit or return it. The queue is optional and applies only when formal review is on.

**What stays the same under any model?** All outputs are marked, gated and logged drafts that a student reasons through and a supervising attorney reviews. The README states that nothing leaves the clinic without going through the supervision model chosen at setup.